**Code review: delegation options for a Claude Agent SDK agent (Python)**

The change below is meant to let a main agent pass finance questions to a subagent, a specialist agent named `financial-analyst`. The project also configures hooks (scripts that run automatically around tool calls) in `.claude/settings.local.json`.

```python
options = ClaudeAgentOptions(
    model="claude-opus-5-5",
    allowed_tools=["Task"],
    cwd="chief_of_staff_agent",
    setting_sources=["project"],
)
```

**Comment 1, naming.** `Task` was the delegation tool's name before claude-agent-sdk 0.2. It is still accepted, so this is not a bug, but the tool is now called `Agent`.

**Comment 2, blocking.** `"project"` covers `.claude/settings.json`, shared settings, CLAUDE.md and slash commands. Your hooks are in `.claude/settings.local.json`, which this list omits. Add `"local"` or they will not load.

**Comment 3, missing step.** Subagent setup has three parts: allow the tool, tell the main agent how to delegate, and add a markdown file per subagent under `.claude/agents/`. No system prompt is set here. Either add one or put the delegation rule in CLAUDE.md, and confirm that `.claude/agents/financial-analyst.md` exists.

**Suggested version**, matching the Claude Cookbook's chief of staff notebook (published September 12, 2025):

```python
from claude_agent_sdk import ClaudeAgentOptions, ClaudeSDKClient

messages = []
async with ClaudeSDKClient(
    options=ClaudeAgentOptions(
        model="claude-opus-5-5",
        allowed_tools=["Agent"],
        system_prompt="Delegate financial questions to the financial-analyst subagent. Do not try to answer these questions yourself.",
        cwd="chief_of_staff_agent",
        setting_sources=["project", "local"],
    )
) as agent:
    await agent.query("Should we hire 5 engineers? Analyze the financial impact.")
    async for msg in agent.receive_response():
        messages.append(msg)
```

`query()` sends the question, and iterating over `receive_response()` gathers the messages.